Forecasts, transactions, agencies and major defense programs are four government subjects, apart from contracts and grants, that each have a dedicated search tool in Claude through one marketplace integration. The tools are named Search_Federal_Forecasts, Search_Federal_Transactions and Search_Federal_Agencies for the federal subjects, and Search_Major_Defense_Programs for defense programs. They are part of GovTribe, which the Claude marketplace lists for searching government procurement and spending data.